**I'm writing our runbook for adding a customer to Enterprise Frontier Safeguards on Amazon Bedrock. Once the project and user profile are linked, what steps remain?**

Two AWS CLI commands remain, and both act on that end customer's Bedrock project. First, `aws bedrock put-project-data-retention-storage` saves the S3 bucket and KMS key on the project. Second, you enroll the project in Enterprise Frontier Safeguards (EFS), the program that keeps retained Claude prompts and responses in customer-controlled storage:

```bash
aws bedrock put-trusted-access-program-project-enrollment \
  --program-identifier anthropic-efs \
  --project-identifier "$PROJECT_ID" \
  --opt-in enabled \
  --region us-east-1
```

List storage before enrollment in the runbook. The program identifier for the project is `anthropic-efs`, which differs from `anthropic-efs-platform`, the identifier your company used when it applied to become a platform. Run both commands again for every end customer who uses EFS.